A solar installation company is choosing where to host an agent for its field crews. The agent will be built on Managed Agents, and its custom tool will fetch inverter datasheet passages, each with a title and link. The developer needs a platform where that combination is offered.

Those passages are search results, meaning `search_result` content blocks. With Managed Agents they are listed as available, for all models, on three platforms: the Claude API, Claude Platform on AWS and Claude Models on Google Cloud (Anthropic managed). Amazon Bedrock, Amazon Bedrock (bedrock-runtime), Claude Models on Google Cloud (Google managed) and Microsoft Foundry list the feature for the Messages API alone.

On any of the three, the datasheet blocks travel in tool results such as a `user.custom_tool_result` event, never in `user.message` events. Each block includes `citations` with `enabled` set to `true`, and `agent.message` events still don't include citations.